# Troubleshooting Claude Desktop devices that have both a managed profile and an Enterprise Admin Console organization

A managed profile here means a macOS configuration profile, a Windows registry policy, or `/etc/claude-desktop/managed-settings.json` on Linux.

**The device uses 24 hours, not the console's `relaunchEnforcementHours`.**
Check whether the profile contains only the network proxy keys. Such a device disregards the console's value and takes the 24-hour default. One fix is to set `relaunchEnforcementHours` and `configRecheckIntervalMinutes` together in the profile.

**A device that left the console long ago is back on it after an update.**
The device left on a release before 2.37337.0, and its profile has no key that restricts the deployment mode. After updating to 2.37337.0 or later, it returned to the console's configuration. Add `disableDeploymentModeChooser` to the profile before the remaining devices update. On a device that has already updated, the added key takes effect at the next launch.

**A device moved off the console shows the organization's sign-in screen or a Restart required prompt.**
On 2.37337.0 or later, the cause can be the same missing key: one that restricts the deployment mode, or `forceLoginOrgUUID` for standard Claude Desktop. Without it the device normally goes back to the console without asking. When the user's sign-in to the organization has expired, or you removed the user, the app shows the sign-in screen or **Restart required** instead.

**Conversations are missing after the return to the profile.**
They aren't deleted. Conversations created under the console's configuration stay on the device, but the history under the profile doesn't list them.